**Claude Academy and the Claude account behind it**

Claude Academy is Anthropic's home for learning. It offers structured courses and tutorials on AI and on Claude, and it is free. Anyone can look through the catalog without signing in at all.

Signing in adds two things: Academy saves the learner's progress through a course, and the learner becomes able to earn completion badges. A free Claude account is enough for both. No paid plan is required, no work account is required, and a personal Claude account works.

Academy has its own web address, separate from Claude, which is why someone who already uses Claude is still asked to sign in. The step is a quick one-time authorization. The learner clicks "Sign in", is sent to claude.ai, approves the request there, and is returned to Academy. The learner's Academy identity is the Claude account itself, so there is nothing separate to manage. A person who has no Claude account yet has to create one at claude.ai first, and the lack of one is a common reason that sign-in fails.

The other common sign-in problem affects people who hold more than one Claude account, or who belong to more than one organization. Academy connects to whichever one is signed in at claude.ai at the moment the learner authorizes. Someone who ends up connected to the wrong one should sign out of claude.ai, sign back in with the account they want, and try the Academy sign-in again.